# Decision Guide: Questions for a Nonprofit Leader Weighing Claude for Nonprofits

**Which plans are discounted?** Anthropic's Claude for Nonprofits offers both Team and Enterprise plans at nonprofit rates. An organization should check whether it is based in a low- or middle-income country, since nonprofits in those countries receive the deepest discounts.

**What does Anthropic say about community trust?** It lists advanced permissions, security compliance, no training on data by default, and decisions that remain with the nonprofit's own team.

**What governance work falls to the organization?** The Claude for Nonprofits plugin supports three setup tasks that Anthropic groups under setting up Claude responsibly: mapping where files and records are kept, teaching Claude the organization's way of writing, and telling staff what the organization's AI policy permits. By default, the organization's data is not used to train Anthropic's models.

**How widely might access be given?** Braven offers one example of an organization-wide approach. It said that everyone there has access to Claude, that it ran its own training, and that its IT team built Claude skills now shared across the whole organization. Braven added that it believes in using AI itself and constantly testing what works and what doesn't.

**Has anyone reported savings?** One nonprofit quoted by Anthropic said that it used Claude to lay out, for a partner agency, the difference between paying retail and buying through the nonprofit. It reported that the agency now feeds the same neighbors while spending 40% less. That is one organization's account of one partner agency.